An API key or a workspace ID is how a developer on Claude Platform chooses which workspace handles a request, and that choice is the way to keep some traffic on Anthropic's beta Zero Data Retention offering and the rest off it. Suppose an application calls one model that requires data retention and another that doesn't. If both calls go to a workspace with Enterprise Frontier Safeguards (EFS) enabled, EFS applies to both, because it can't be set per model. Treating the two calls differently takes separate workspaces.